**Our app already has some analytics events scattered around. How does Product Tracking Skills account for what exists before proposing a new plan?**

Two skills in the Product Tracking Skills plugin for Claude cover this situation, and they run back to back. First, /product-tracking-audit-current-tracking takes an inventory of what is already instrumented in your product. Next, /product-tracking-design-tracking-plan produces the tracking plan, which the plugin's marketplace listing describes as opinionated and as including explicit deltas, meaning the differences are spelled out. In the plugin's lifecycle, these are the third and fourth steps, coming after the product has been modeled and before the implementation guide is generated.